# One revocation, every user cut off

Revoking a single credential can stop model requests for everyone who got the same Claude Desktop configuration, because they all use that one credential. Until the provider or gateway stops accepting it, the credential stays usable, which is what allows it to carry a turn in an SSH remote session through a disconnect. It is available only where the provider supports it on a remote host. This option is the static API key or bearer token.